Picture an agent on the Claude API that runs with thinking off at `high` effort and uses a per-message effort change to go down to `low` for a simple follow-up. Both levels are at or under `high`, yet the change itself sets another level while thinking is off, which the API can refuse. The refusal is a 400 `invalid_request_error` that reads `messages.{i}: output_config.effort '{level}' differs from the '{current}' in effect before it; effort cannot change when thinking is disabled on this model. Use effort '{current}', or enable thinking.`